**Account & usage dialog: session cost and tokens**

The Account & usage dialog in the Claude Code VS Code extension began showing the session's cost and token usage in version 2.1.277, released September 18, 2026. The session manager gained the same information. The addition applied where plan limits do not apply, which the release listed as Vertex, Bedrock, Foundry and API key use.